**Seeing the approach first, or going straight to work, in Claude Science**

One researcher might want to see how Claude intends to handle a dataset before anything starts. Another might already know what they want and prefer that Claude begin right away. Claude Science, which adds plugins and interactive viewers to Claude, supports both preferences through a simple request. The first researcher asks Claude for a plan up front, and the second asks Claude to skip the plan, which Claude might otherwise show before long work or a choice that belongs to the user.